**Triggering dropped thinking on purpose in Python**

To watch `claude-opus-5-6` lose thinking blocks after a deliberate edit, loop over several user turns and store each `response.content` as the assistant message. Pass `anthropic.omit` for `system` until the final turn, then pass "Answer briefly." With `"drop_block"`, the Claude API drops blocks whose preceding content changed and reports them as `thinking_dropped` entries in `input_transformations`. Because the setting depends on a beta header, the Python SDK call is `client.beta.messages.create` with `betas`.

```python
import anthropic

client = anthropic.Anthropic()
prompts = [
    "How many positive integers below 500 have exactly 6 positive divisors?",
    "How many have exactly 8?",
    "How many have exactly 10?",
]

history = []
for number, prompt in enumerate(prompts, start=1):
    history.append({"role": "user", "content": prompt})
    response = client.beta.messages.create(
        model="claude-opus-5-6",
        max_tokens=16000,
        thinking={
            "type": "adaptive",
            "block_binding": {"prefix_mismatch_behavior": "drop_block"},
        },
        system="Answer briefly." if number == len(prompts) else anthropic.omit,
        messages=history,
        betas=["thinking-binding-controls-2026-08-01"],
    )
    history.append({"role": "assistant", "content": response.content})
    entries = response.input_transformations or []
    for entry in entries:
        if entry.type == "thinking_dropped":
            print(entry.type, entry.path, entry.reason)
```